**Where each value comes from: filling in the gateway's Helm settings**

On Kubernetes, the egress gateway of self-hosted Claude Managed Agents (`cma-egress`, a proxy between sandboxes and the internet) needs several values that only your environment can supply.

**The gateway's address.** Run `kubectl get svc -A` and read the `CLUSTER-IP` column, which shows addresses in the cluster's Service range. Pick a free IPv4 address in that range and append port 3128.

**The hostnames.** Take them from your agents' work. With the gateway on, it is the sandboxes' only path to the internet, and it connects to nothing outside `egress.allowed_hostnames`. Every host that commands download from belongs there, as an exact public hostname with no wildcard.

**The port policy choice.** This upgrade adds a network policy over the servers' pods that closes metrics port 9464 and admits every source on API port 8400. Since policies add up, your own limit on 8400 survives only if you add `egressGateway.ownAPIPortPolicy: true`, after which your policies must admit the required sources.

These values go in `cma-server-values.yaml`, merged into the `server` block if one exists:

```yaml
egressGateway:
  enabled: true
  proxyAddress: 34.118.224.53:3128
server:
  config:
    egress:
      allowed_hostnames:
        - api.github.com
```

```bash
helm upgrade cma-server kubernetes/server/chart --namespace cma-server -f cma-server-values.yaml --wait
```

**The Service names.** Next, `kubectl -n cma-server get svc` lists the server's two Services. A new install calls them `cma-server` and `cma-server-egress`. Use the names it prints in `cma-values.yaml`, where the final install step changes `egress.mode` and adds a `gateway` block. Keep the file's other `egress` values.

```yaml
egress:
  mode: gateway
  gateway:
    serviceIP: 34.118.224.53
    serverService: cma-server
    serverEgressService: cma-server-egress
    apiServerCIDRs:
      - 203.0.113.10/32
```

`serviceIP` repeats the address you chose, and `kubectl get endpoints kubernetes -n default` prints the API endpoint's addresses for `apiServerCIDRs`.